# How to Recover When a Clinical Trial Protocol Run Stops

These steps apply to Full Protocol mode of the clinical-trial-protocol-skill, from the anthropics/life-sciences repository, which generates trial protocols for medical devices or drugs in Steps 0 through 5.

**1. Identify the failure.** An error with installation instructions during Step 1, the research step, means that the MCP server is unavailable. The skill needs this server for protocol research and has no fallback.

**2. Install the server if it is missing.** Follow the instructions displayed. The skill lets you retry once the MCP server is installed.

**3. Choose between retrying and exiting.** Whenever a step fails, the skill directs Claude to ask you whether to retry or exit, and to save the current state so that the run can be resumed.

**4. Restart the skill when you are ready.** The full workflow's first act is to look for this file:

```
waypoints/intervention_metadata.json
```

If the file is found, the skill loads the metadata, reads the `completed_steps` array and continues from the next step that is not yet complete. If no such file exists, the run starts at Step 0.

**5. Rely on the saved files, not the old chat.** Waypoints are the files in `waypoints/` where the steps store their results. Each subskill, the instruction file behind a single step, is designed to take its input from those files alone. It does not draw on conversation history or on context from previous steps, it produces its whole output in one execution, and it can run standalone.

As an illustration, suppose Step 0 finished and Step 1 failed because the server was missing. After installation and a restart, the metadata shows Step 0 as done, and the workflow resumes at Step 1.